**Q: We're a Google Cloud shop. Is there an officially supported production setup for Claude apps gateway on GCP that I can copy as is?**

There is a worked example, but it isn't a supported production deployment. The Google Cloud example in the Claude Code docs runs the Claude apps gateway container on either Cloud Run or GKE and forwards model requests from Claude Code clients to Google Cloud's Agent Platform, which serves as the model upstream. It targets customer-managed infrastructure, and it shows one way the parts connect, including Cloud SQL for PostgreSQL, Secret Manager and service-account authentication. Study it to understand the layout, then adapt it to your own environment. The platform-agnostic requirements are in the gateway's deployment guide.